A web designer is building a reusable email layout for a client's bicycle shop. He wants to see which layouts already exist in the client's account, add a new one in HTML, and try it out.

The shop uses Brevo, and the Brevo plugin in the Claude marketplace provides four template tools: `templates_get_smtp_templates`, `templates_get_smtp_template`, `templates_create_smtp_template` and `templates_send_test_template`. Their names line up with his steps: get the templates, get a single one, create one, and send a test.

The listing says that Claude can generate HTML email templates and that they are saved directly to the Brevo account for review. The designer connects the account, describes the layout and checks the result in Brevo. Although one tool name refers to sending a test, the listing states that Claude will never send or schedule email campaigns.